**Execution order need not match request order**

An agent asks to run a `bash` command, then asks to call an MCP tool, and both calls pause for approval. You allow only the second. That second call can begin right away, with the `bash` command still pending, provided the Claude Managed Agents (beta) session has async tools. The behavior belongs to sessions with async tools, where the `user.tool_confirmation` event that allows a call can let it start ahead of an older call that has no answer yet.